**Can I rename any of our Claude Enterprise RBAC Groups over the API, including the ones our identity provider set up?**

Not all of them. The Claude platform's organization API updates an RBAC Group's name through a POST request to the group's own path:

```
POST /v1/organizations/rbac_groups/{rbac_group_id}
```

Groups provisioned by an identity provider, which have the source type `"scim"`, cannot be modified via the API, so this call will not rename them. A group that was created through the API has the source type `"direct"` and falls outside that restriction. Note that the update uses the POST method on a path that includes the group's ID.